A model picker is being added to the settings screen of a screenwriting app. The developer reuses the loop that already reads Claude Managed Agents (beta) sessions, which sends `page` and waits for `next_page` to be `null`. Pointed at the Claude API's Models list, the loop finds no `next_page` field to follow.

The two lists use different cursor schemes. Most Managed Agents list endpoints take `page` and return `next_page`. Models, Message Batches and several Admin API endpoints take `after_id` or `before_id` as parameters, and their responses carry `has_more`, `first_id` and `last_id` in place of `next_page`.

The model picker needs its own paging code built on those fields, and the same code path suits Message Batches. Before applying either loop to another endpoint, the developer confirms the exact pagination fields on that endpoint's reference page.